A dependency-update notifier cares only about a vendor's release announcements, which live under `example.com/blog`. The developer pastes that string into the lists for both searching and page reading, and the agent is refused.

Claude Managed Agents treats the two tools differently. A `web_search` domain may carry a path suffix, so `example.com/blog` is accepted there, provided the suffix has no spaces and none of `?`, `#`, `$`, `,`, `|`, `^` or `!`. A `web_fetch` domain cannot carry any path.

```json
"configs": [
  { "type": "web_search", "name": "web_search", "enabled": true,
    "allowed_domains": ["example.com/blog"] },
  { "type": "web_fetch", "name": "web_fetch", "enabled": true,
    "allowed_domains": ["example.com"] }
]
```

Even for `web_search`, plain hostnames are the preferred form, because the search provider matches a path suffix as a URL pattern.